**Replacement uploads look like new uploads to an Inference hooks server**

An AI security server in a Claude Enterprise organization can't detect that an upload overwrites an existing file, because the Inference hooks file frame (sent under file checks, in beta) has no marker for it. In a replacement, the type, size, Microsoft Purview labels, and content all refer to the incoming file. One field in the `file` object is the exception: the name of the file already stored is what appears in `file_name`.